Someone who wants both an MCP server and ready-made skills for Couchbase can get the two together from the Claude plugin marketplace. The pairing appears in the listing's opening words as "MCP Server + Skills," and the listing describes the package as official. It is published there under the name Couchbase, with an "Add to Claude" link.